**Q: A lot of what we know about our legacy systems lives in old runbooks and in a few experts' heads. How does Anthropic propose keeping that through a migration?**

Anthropic's financial services guide to building autonomous AI agents addresses this as documentation and knowledge preservation, which it says captures decades of embedded expertise. It describes two routes.

For written material, Claude analyzes existing documentation, code comments and runbooks, and synthesizes the information into knowledge bases. For expertise held by people, interactive sessions with experts generate technical documentation, architectural diagrams and training materials. The guide's stated goal is successful knowledge transfer across technology generations.